**Code review: two imports that do not match a `client.beta().messages()` call in Java**

A pull request for a Java application built on the Claude API sends a request through `client.beta().messages()` and reads the reply as a `BetaMessage`. Its import block looks like this:

```java
import com.anthropic.models.messages.MessageCreateParams;
import com.anthropic.models.beta.messages.BetaMessage;
import com.anthropic.models.beta.messages.AnthropicBeta;
```

*Comment on line 1.* This is the wrong `MessageCreateParams`. The Claude API Java SDK defines a class with that name twice, once in `com.anthropic.models.messages` and once in `com.anthropic.models.beta.messages`. The client path decides which one applies. Calls through `client.messages()` work with `com.anthropic.models.messages.*`, and calls through `client.beta().messages()` work with `com.anthropic.models.beta.messages.*`. This file calls the beta path, so it needs the beta class.

*Comment on line 2.* No change is needed. `BetaMessage` is a beta-endpoint type and sits in `com.anthropic.models.beta.messages`. If the file later needs `BetaStopReason`, `BetaContextManagementConfig`, `BetaMcpToolset`, `BetaRequestMcpServerUrlDefinition` or one of the `BetaTool*` classes, those come from the same package.

*Comment on line 3.* The package is one level too deep. `AnthropicBeta`, the class that holds the beta-flag constants, belongs to `com.anthropic.models.beta`, without the `.messages` suffix.

The corrected block is:

```java
import com.anthropic.models.beta.messages.MessageCreateParams;
import com.anthropic.models.beta.messages.BetaMessage;
import com.anthropic.models.beta.AnthropicBeta;
```

*Note for other reviewers.* Many beta-endpoint types announce themselves with a `Beta` prefix, but `MessageCreateParams` has the same simple name in both packages. The body of a method does not show which one is in use, so compare the import line with the client call.